The finance lead at a translation agency notices that a home-built usage dashboard reports more tokens for some streamed Claude jobs than seems plausible. The dashboard code keeps a running total and adds the `usage` numbers from every `message_delta` event that it sees.

In a Claude Messages API stream, `message_delta` events report top-level changes to the final `Message` object. They come after the content blocks and before the final `message_stop`, and a stream can contain one or more of them. The token counts in their `usage` field are cumulative: each event already includes what earlier ones counted. Summing them double-counts tokens whenever more than one such event arrives.

The dashboard should overwrite its stored counts at each `message_delta` instead of adding to them, and record the latest values when `message_stop` arrives.